Working prototypes or apps in minutes, with no code written by the designer, developer or product manager, is one outcome reported for a design platform that uses Claude. Three others accompany it: automation of time-consuming tasks lets teams try more design and product ideas, people who are not designers can visualize ideas and join the design process, and Claude Sonnet was consistent on speed, design intent and code quality. These four points are the key results in Anthropic's customer case study on Figma.